# Worked example: inviting a user and creating a service account with the Claude API

An administrator has two tasks in an organization: invite a new colleague and set up a service account. Both are handled through the Claude API's beta Organization endpoints.

She begins with the colleague. Create Invite invites a user to join the organization by email:

```
POST /v1/organizations/invites
```

Later she checks on it, first by listing the organization's invites and then by retrieving this one by its ID:

```
GET /v1/organizations/invites
GET /v1/organizations/invites/{invite_id}
```

The invite went to the wrong address and is still pending, so she deletes it with `DELETE /v1/organizations/invites/{invite_id}`, the call that deletes a pending invite, and creates another.

For the service account, her Admin API key is no use. None of the endpoints under `/v1/organizations/service_accounts` accepts one, whether the operation is create, list, get, update, archive, or adding, listing or removing workspaces. They all require an OAuth access token with the `org:admin` scope. A workload identity federation rule could supply the token, but she logs in instead:

```
ant auth login --scope org:admin
```

With that token she sends `POST /v1/organizations/service_accounts` to create the account, and `GET /v1/organizations/service_accounts` to list the organization's service accounts. She can read it with `GET /v1/organizations/service_accounts/{service_account_id}` and update it with `POST` on that same path. If she decides to archive it, the call is `POST /v1/organizations/service_accounts/{service_account_id}/archive`, again with the `org:admin` token.